A hook, skill, plugin, permission rule, trusted folder, or MCP server set up for Claude Code is common to the terminal and to **Code** in both desktop modes, meaning Claude Desktop on third-party (3P) and standard Claude Desktop with its claude.ai sign-in. The same sharing applies when a user signs in to an MCP server from **Code**, because that sign-in sits in Claude Code's own credential store, used by all three. The setup itself is stored in two shared locations, `~/.claude/` and `~/.claude.json`.